**Why a Claude Code Telegram bot cannot look up old messages**

A user of the Claude Code Telegram plugin may be asked to paste or summarize earlier conversation, which the plugin's README describes as the assistant's way of getting prior context. The bot receives each message only at the moment it comes in, and no `fetch_messages` or `download_attachment` tool exists to reach back. For the same reason, the plugin saves photos immediately, since retrieving them afterward is impossible. The limit comes from Telegram's Bot API, which offers no message history and no search.